Picture a coding agent that works through a long sequence of turns, most of them ordinary and a handful of them real decisions. A smaller Claude model can run that loop and call on a frontier model only when it needs a plan or a correction. The frontier share of the bill rises with the number of times the smaller model gets stuck. On the Claude Platform this arrangement is the advisor strategy, and the smaller model running the loop is called the executor.